**Why does our review checklist say to hand-build `tool_result` blocks instead of using the SDK's error helper?**

It exists because of a rule in the Claude Messages API: one `tool_result` block can't carry both `status` and `is_error`. Async tools use `status` to report a call's state, for example `"running"` while slow work continues or `"failed"` when it goes wrong. Some SDK helpers set `is_error` on your behalf, and the Rust SDK's `error_result()` is one of them. Adding `status` to such a block produces the forbidden pair.

When a helper sets `is_error`, leave it aside and construct the block yourself. In Python, a failed result looks like this:

```python
{"type": "tool_result", "tool_use_id": tool_use_id, "content": "Missing input: package", "status": "failed"}
```